**Five mistaken assumptions about Claude Message Batches in Go**

The Message Batches API runs Messages API requests asynchronously at half the standard price. Developers using the Claude Go SDK sometimes bring these beliefs to it.

**"Any batch can set `max_tokens` to 300,000."** That cap is reached through a beta. The batch has to enable `output-300k-2026-03-24`, and the model has to be one that supports it.

**"Claude Opus 5.6 and Claude Sonnet 5.6 get the higher cap."** Both are outside the supported set, so listing the beta does not raise `max_tokens` to 300,000 for either of them.

**"The beta can be switched on from the standard service."** Batches that need a beta go through `client.Beta.Messages.Batches`. The setting lives in `BetaMessageBatchNewParams`, as this field:

```go
Betas: []anthropic.AnthropicBeta{"output-300k-2026-03-24"},
```

**"Only the creation code changes for a beta batch."** The `Beta` twins extend to the later steps. Polling passes `BetaMessageBatchGetParams`, fetching results passes `BetaMessageBatchResultsParams`, and a successful result is matched as `BetaMessageBatchSucceededResult`.

**"Listing needs a batch ID, like `Get` and `Cancel`."** Those methods act on one batch and take its ID followed by a params struct. `ListAutoPaging` on `client.Messages.Batches` accepts two arguments, a context and an `anthropic.MessageBatchListParams`, whose `Limit` is written with the `anthropic.Int` helper:

```go
iter := client.Messages.Batches.ListAutoPaging(ctx, anthropic.MessageBatchListParams{Limit: anthropic.Int(20)})
```

The result is an iterator alone, so its failures are read from `iter.Err()` when the `for iter.Next()` loop is done.